Running Bash commands in Claude Code's sandbox while skipping their permission prompts takes two keys, since both default to `false` in v2.1.324 and later. One switches the sandbox on, and the other approves most commands inside it. They are `enabled` and `autoAllowBashIfSandboxed`, written together under `sandbox`:

```json
{ "sandbox": { "enabled": true, "autoAllowBashIfSandboxed": true } }
```

An administrator who wants this behavior through managed settings puts `autoAllowBashIfSandboxed: true` in the `sandbox` block of whichever managed source ranks highest.